Mei has a long Claude Code session going on a compiler project. She wants to hand a code search off to a separate helper, but worries that this will throw away the context her session has already cached.

A subagent leaves that cache alone. From the parent's side, the subagent's call and its result are appended to the conversation, so the parent's prefix, the start of the request that prompt caching matches, stays intact.

The subagent does not benefit from the parent's cache, though. It begins its own conversation with its own system prompt and tool set, so the two prefixes differ and its first request can't read what the parent cached. Over its later turns it warms a cache of its own.